## `/status` and the Telemetry row

`/status` in Claude Code has a **Telemetry** row, which a developer reads to check whether the session sends to the OpenTelemetry collector set in the Enterprise Admin Console. A `claude ssh` session sends nothing to that collector, on any computer. On a computer with no managed settings, a session also sends nothing if it uses a claude.ai login, an Anthropic API key, or a base URL of the developer's own.